**How uncaught errors in Claude for M365 are counted**

Errors that the Claude for M365 add-in fails to catch are tallied and sent to Anthropic as a count. That count says which Office app was running and on which platform, with no identifiers attached. This identifier-free tally is the crash metric, which is distinct from the crash log record, a log entry that does include a session ID.